**Am I right that the MindMeister integration can pull in maps I made earlier, not only create new ones?**

You're right. Through the MindMeister MCP server, which links your MindMeister workspace to an AI assistant such as Claude, an authorized assistant can search your existing mind maps and summarize them. MindMeister describes the purpose as letting you "bring map insight into any conversation." If you mapped out a project in MindMeister some time ago, for example, you could ask the assistant to find that map and summarize it while you discuss next steps. This works only after the assistant has been authorized for the workspace.